**Questions and answers: where Claude's adaptive thinking runs and when to adjust it**

*What does the feature do?*
With adaptive thinking, Claude settles for each request whether to think and at what length. You provide no token budget.

*Is it a beta?*
No. Its status is stable.

*Can I use it outside the Claude API?*
Yes. Besides the Claude API, it is stable on Amazon Bedrock, including bedrock-runtime, on Claude Platform on AWS, on Microsoft Foundry, and on Claude Models on Google Cloud, whether Anthropic managed or Google managed.

*Does it qualify for zero data retention?*
Adaptive thinking is ZDR eligible, subject to restrictions for Covered Models.

*Should I tune it on day one?*
Keep the default, under which the request and the model's default effort determine the amount of thinking, until your own tests show an excess or a shortfall. Adjust when simple requests draw long reasoning, when demanding ones get hasty answers, when only certain turns of a conversation are difficult, or when the model responds without thinking unless asked.

*My model answers without thinking. What do I send?*
Give the `thinking` parameter the value `{"type": "adaptive"}`. That request works on models that think only when asked and on those that already think by default.

*What if a cached conversation gets harder halfway through?*
Reach for per-message effort. Effort controls how often and how deeply Claude thinks, and the per-message form is intended for a depth that changes partway through a cached conversation.

*Will every response then include a thinking block?*
No effort level guarantees one, and a factual question can come back without any.